**Minimum files for a Claude Code plugin skill: just SKILL.md, correct?**

Correct. The example-skill template in Anthropic's anthropics/claude-plugins-official repository lists a single required file, the main skill definition named SKILL.md. It goes in a directory named for the skill, under the plugin's `skills/` folder:

```
skills/
└── skill-name/
    └── SKILL.md          # Main skill definition (required)
```

That gives the path `skills/skill-name/SKILL.md`. The template treats the other things it shows in a skill directory, such as a README.md or folders for references, examples and scripts, as optional supporting files. Its own definition follows the same pattern, sitting at `skills/example-skill/SKILL.md` within example-plugin.